# Questions and answers: failed turns in Claude Managed Agents

These answers concern `session.error` events, which the Claude API's beta List Events endpoint (`GET /v1/sessions/{session_id}/events`) returns when a problem occurs during session execution. The `retry_status` object inside the event's `error` tells the client what to do next.

**The error says `exhausted`. Is the session over?**
No. Only the turn is dead. The session returns to idle, and the client may send a new prompt.

**What happens to messages the agent never read?**
Unread user messages remain in the queue for a later turn.

**Why is my session still `running` after `exhausted`?**
A session with `async_tools` enabled can stay `running`, and no time limit applies. You can send a new prompt before it goes idle, with the risk that this ends open tool calls.

**Why did it go idle with `requires_action`?**
That can happen after an `exhausted` error when a tool call is still waiting on the client.

**How do I tell an overloaded model from a rate limit?**
Read `error.type`. Overload is `model_overloaded_error`, which is emitted once automatic retries have been exhausted. A rate-limited model request is `model_rate_limited_error`. Any model request that fails for another reason is `model_request_failed_error`.

**My agent uses several MCP servers. Which one failed?**
Look at `mcp_server_name`. It is part of both `mcp_connection_failed_error`, reported when connecting to an MCP server fails, and `mcp_authentication_failed_error`, reported when authenticating to one fails. Both errors also have a `message` and a `retry_status`.